**How to Start and Configure Claude Code's Sandboxed Bash Tool**

These steps follow Anthropic's guidance of October 8, 2025, when the underlying sandbox runtime was in research preview.

**1. Launch with the sandbox.** Anthropic told users to run:

```
claude --sandbox
```

Claude Code then uses the sandbox runtime around its bash tool, letting Claude run commands inside limits you set, with fewer permission prompts.

**2. Know what the filesystem boundary covers.** The sandbox grants read and write access to the current working directory. Modification of any file outside that directory is blocked. You can adjust this by allowing or disallowing specific file paths.

**3. Know how network traffic leaves.** Internet access is possible only through a unix domain socket connected to a proxy server that runs outside the sandbox. The proxy restricts which domains a process can connect to, and it handles your confirmation when a new domain is requested. Specific domains can be allowed or disallowed, and for further security Anthropic supports customizing the proxy to enforce arbitrary rules on outgoing traffic.

**4. Respond to notifications.** Should Claude try to access something beyond the sandbox, you are notified immediately and decide whether or not to allow it.

**5. Expect the same rules for child processes.** Enforcement happens at the operating system level, using primitives such as Linux bubblewrap and macOS seatbelt. The restrictions therefore apply to any scripts, programs or subprocesses that a command spawns, and not only to Claude Code's direct interactions.

The same announcement directed anyone who wanted to try Claude Code on the web, the cloud-hosted option, to claude.com/code.